**How many keys does a test setup need if it has to hit the whole Compliance API? I was hoping one Admin API key would do.**

Plan on two key types. A Compliance API sandbox that reaches every endpoint consists of a Claude Enterprise sandbox organization and a Claude Console organization, linked under the same parent organization. Each half contributes a credential. The Admin API key, created in Claude Console, exercises the Activity Feed, which is the log of who did what and when. The Compliance Access Key, created in claude.ai, exercises the chat, file, project, and session endpoints. With only the Admin API key, your tests would stop at the Activity Feed and never touch those content endpoints.